**Do my Bash allow rules still count in Claude Code's auto mode?**

*My understanding was that turning on auto mode throws away all my shell allow rules and sends every command to the classifier. True?*

Only partly. Auto mode, in which a classifier reviews tool calls in place of routine permission prompts, makes Claude Code drop broad allow rules such as `Bash(*)`. Narrow Bash and PowerShell allow rules, such as `Bash(npm test)`, stay in effect by default. Claude Code resolves them before the classifier runs, so a command approved by one never reaches the classifier.

The exception is a command that carries per-command allowed domains, which isn't resolved ahead of the classifier. If you want your shell allow rules suspended in auto mode, set `autoMode.classifyAllShell` to `true`.